**Our CI job passes whenever the archive validation call returns 200, yet a broken marketplace slipped through. What did we miss?**

The status code isn't the verdict. Validate Plugin Marketplace Archive (`POST /v1/organizations/plugin_marketplaces/validate_archive`), in the Plugins API for Claude Enterprise organizations, can answer HTTP 200 with `"valid": false` in the body. Even an archive that can't be read as a marketplace is reported this way instead of being refused. Make the job read `valid`, which is true only when `marketplace.json` is well-formed and a synchronization into claude.ai would skip no plugin. Warnings never turn it false, so inspect `plugin_warnings` separately if you care about them. For a failure, look at `manifest_error` and `plugin_errors`.